**Keeping Claude's reasoning intact across tool calls**

When an application runs tools for Claude and feeds the results back, reasoning can be part of that cycle, and the application is responsible for returning the thinking blocks. Moving such a block into a `user` message gets a 400 error from the Claude API:

```text
messages.{i}.content: thinking blocks may only be in `assistant` messages
```

Besides which blocks to return, a developer has to account for mid-turn changes, for tool choice, and for the places where thinking shows up. These rules together make up thinking with tool use.